A product manager remembers that her team settled a pricing question last month, but she cannot recall whether it happened in a chat thread, an email or a shared document. She does not want to open each tool and search it separately.

The `search` skill in Anthropic's enterprise-search plugin handles this case. It lives in the GitHub repository anthropics/knowledge-work-plugins, in the file `enterprise-search/skills/search/SKILL.md`. The skill searches across all connected MCP sources, meaning the tools such as chat and email that are linked through MCP settings, in a single query. It has Claude decompose her question, run searches in parallel and synthesize the results. The skill takes one argument, her question, as its frontmatter shows:

```
name: search
argument-hint: "<query>"
```

She asks once, and the answer draws on every tool she has connected.